Finding the exact moment a subject came up in a recorded Zoom meeting is one task a Claude user can handle by asking a question. For example, someone could ask when a project timeline was discussed in a meeting recording in order to locate that part quickly. The Claude marketplace lists this ability among the features of the Zoom for Claude connector, which also searches meetings in natural language.